**Q: A colleague mentioned something called "Google Search Console by PaidSync.ai." Is that a standalone app, or what exactly is it?**

It is a plugin listed in the Claude marketplace. Its listing describes it as a set of Google Search Console skills, written for two audiences: site owners and SEOs, meaning people who do search engine optimization. The skills in Google Search Console by PaidSync.ai deal with search problems such as pages that are not on Google and queries that are losing clicks. They can run on data you export from Search Console, or on live data through the PaidSync connector that comes bundled with the plugin.